Kwame's users approve his whiteboard add-on in their browser and are then left on a blank page on his server. He wants them to end up back in Zoom with the app open, and he needs the list of steps his server has skipped.

The Zoom Apps SDK OAuth reference in the Zoom plugin, part of Anthropic's knowledge-work-plugins repository, gives the sequence for the web-based flow used at initial install. After the user authorizes, Zoom redirects to the app's redirect URI with two query values:

```
YOUR_REDIRECT_URI?code=AUTH_CODE&state=STATE
```

From there the backend does four things in order. It validates the `state`, exchanges the `code` for tokens, gets a deeplink (a URL that opens the app in Zoom), and redirects the user to the Zoom client. Kwame's page stays blank because his handler stops at receiving the redirect, so he has to add those four steps.